**Customer use** is the answer to give if Anthropic's Verification Portal asks what an AWS account is used for while you link it for zero data retention (ZDR) for end customers on Amazon Bedrock. The link is one of three actions that an admin who can accept the terms completes in that browser within 10 minutes of the portal opening. First comes signing in to the chosen organization, even with an active sign-in. Then the account is linked, even if it's already linked there. Last, the admin accepts the **Platform Zero Data Retention terms**, unless the company has already accepted them.